# Side by side: interleaved thinking and progress updates

Between two tool calls, a model such as Claude Opus 5.5 can produce two kinds of content that are easy to confuse.

| | Interleaved thinking | Progress update |
| --- | --- | --- |
| What it is | Claude's reasoning between tool calls | A short note on what Claude found and what it does next |
| Is it reasoning? | Yes | No, it is written for the person watching the agent |
| With `thinking.display` set to `"updates"` | The reasoning block stays empty | The thinking block has text |

The two are independent. A single response may hold interleaved thinking alone, progress updates alone, or the two together, so a parser should not assume that one implies the other.

The `"updates"` value is a beta setting on select models. It belongs to the Messages API and needs the beta `thinking-display-updates-2026-08-18` on each request. Managed Agents offers no counterpart: an agent has no `thinking` field, which leaves no place for a display setting.

Two properties of progress updates follow from the fact that the visible text is only a summary of a longer note.

First, the block matters more than its text. On the next request, the thinking block is what hands Claude Opus 5.5 its full note, so the app appends the entire response to `messages`, exactly as it does for any thinking block. In Python:

```python
messages.append({"role": "assistant", "content": response.content})
```

Second, the bill follows the full note. Each update is charged as output tokens at its full length, and the charge is the same when the app never puts the update on screen.